`_request_id`, the property that holds a request's ID in the Anthropic Python SDK, is public even though its name starts with an underscore. Application code can read `message._request_id` on the object returned by `client.messages.create()`. The exception does not extend to similar names: other properties, methods and modules with an `_` prefix are private unless they are documented otherwise.